**Q: Are the outputs of the scientific-problem-selection workflow any use to me privately, away from committees and funders?**

Personal reflection is one of the uses that Skill 9, the meta-framework in the bio-research plugin of Anthropic's knowledge-work-plugins repository, lays out. Each quarter, review the Decision Tree (Skill 5) and update your milestones. After a setback, consult the Adversity Playbook (Skill 6), which catalogs anticipated crises and the upgrade strategy for each. When you are stuck, use Problem Inversion (Skill 7), the analysis that pre-plans three inversion strategies for your likely obstacles. Once a year, do a full review of the workflow and consider new projects.